Netlify Enterprise deploys apps, sites and agents to a global edge network and provides preview URLs on every change. It joined Claude Marketplace in the additions that Anthropic announced on November 4, 2026. Anthropic says that it helps teams take what they build with Claude from prototype to production with no infrastructure to configure. The product includes SSO (single sign-on), role-based access and audit logs.